**Fast mode in Claude Code runs on Opus 4.6, right? I tuned my workflow around that and would like to stay on it.**

Opus 4.6 was the previous default. Claude Code 2.1.142, released May 14, 2026, switched fast mode to use Opus 4.7 by default. The same release provided an override for people in your position, an environment variable that pinned fast mode to Opus 4.6:

```
CLAUDE_CODE_OPUS_4_6_FAST_MODE_OVERRIDE=1
```

As of 2.1.142, leaving the variable unset gave you Opus 4.7 in fast mode, and setting it to `1` kept fast mode on Opus 4.6.